**`claude` still missing after editing PATH on macOS or Linux**

Three causes explain why Claude Code's `claude` command can stay missing after a PATH edit. First, the terminal may be older than the change. Existing windows hold on to their previous PATH and terminals inside an editor inherit the editor's, so start a new window or quit and relaunch the editor. Second, the line may not have been saved; empty output from `grep -n '.local/bin' ~/.zshrc` (substitute your shell's file) means you should rerun the PATH commands. Third, the line may sit in a different shell's file, so identify your shell with `echo $0`.